**Sending Claude Code feedback while signed out**

Submitting a report from Claude Code's `/feedback`, `/bug`, or `/share` dialog without being signed in can fail, leaving the report undelivered. The remedy has two steps: sign in with the `/login` command, and send the report again. You can recognize this case because the error reads `Couldn't send feedback` followed directly by `: not signed in. Run /login, then retry.`